Covering for a colleague on leave, an associate general counsel has to work out which law firm is running a dispute and which person inside the business owns it.

Both answers are in the `_log.yaml` row that the `/matter-intake` skill writes. The skill belongs to the litigation-legal plugin in Anthropic's claude-for-legal repository. The `outside_counsel` block holds `firm`, `lead`, `email` and `engagement`. The `internal_owners` block holds `business_lead`, `hr_partner` and `comms_contact`. These are the two blocks with the skill's sample data:

```yaml
  outside_counsel:
    firm: "Wilson Sonsini"
    lead: "J. Reyes"
    email: "jreyes@wsgr.example.com"
    engagement: signed
  internal_owners:
    business_lead: "Jane Smith"
    hr_partner: null
    comms_contact: null
```

The lead partner's email is collected because `/oc-status` uses it to draft status requests. The intake asks for an HR partner if the matter concerns employment, and a comms contact if it carries reputational risk.